Claude Fable and Claude Mythos models pair up by version on Anthropic-operated platforms such as the Claude API. `claude-fable-5` and `claude-mythos-5` have a tentative retirement not sooner than June 9, 2027. For `claude-fable-5-1` and `claude-mythos-5-1` it is not sooner than September 1, 2027, and for `claude-fable-5-2` and `claude-mythos-5-2` not sooner than November 9, 2027. All six are Active, meaning fully supported and recommended. `claude-mythos-preview` differs: it was deprecated on June 9, 2026, and its retirement date is to be announced. Partner-operated platforms set their own schedules.